**How contextual embedding similarity is computed and read**

Computing contextual embedding similarity takes two steps. First, the generated summary and the reference summary are each turned into an embedding, which is a vector representation of the text. Second, the similarity of the two vectors is calculated, often as cosine similarity. A higher result indicates that the generated summary has captured the semantic meaning and context of the reference, and this holds even when the exact words are different. The metric is one option for the empirical evaluation of a legal summarization prompt on the Claude API.